**Q: Agent built on the Messages API, several tools, feels slow. It runs one tool call, waits, then runs the next. Any fix?**

Run the independent tool calls in parallel. Independent means that one call doesn't need the result of another. If your agent looks up two unrelated things, for example, neither lookup has to wait for the other to finish, and running them at the same time shortens the total wait for your users.

The condition matters: the advice applies to independent calls. A call that needs an earlier call's output still has to come after it. Parallel calls pair well with streaming, which lets users see which tool Claude chose while they wait.